Staff at a film festival drop press kits into a web form so that Claude can field journalists' questions. The confirmation screen says only "Done", and the developer would like it to show a reference, a size and an end date.

All three come back from the upload call in Claude Platform's Files API. With the TypeScript SDK (0.119.0 or later, no beta header), the object that `client.files.upload` returns, here named `uploaded`, carries them:

```typescript
console.log(`File ID: ${uploaded.id}`);
console.log(`Size: ${uploaded.size_bytes} bytes`);
console.log(`Expires at: ${uploaded.expires_at}`);
```

`id` is the value to save, because later Messages API requests pass it as `file_id`. `size_bytes` gives the size in bytes. `expires_at` says when the file expires and is `null` for a file with no expiry, a case that the screen should handle. The Files API is not available on Amazon Bedrock or Google Vertex AI.